**Q: I'm fairly new to Swift packages. How do I get Claude for Foundation Models into my project, and what do I import?**

Add the package to the `dependencies` in your `Package.swift`:

```swift
dependencies: [
  .package(url: "https://github.com/anthropics/ClaudeForFoundationModels.git", from: "0.1.0")
]
```

If you prefer Xcode's interface, choose **File ▸ Add Package Dependencies…** and enter that repository URL instead.

After that, add `ClaudeForFoundationModels` to your target's dependencies. In your Swift files, import it alongside Apple's framework:

```swift
import FoundationModels
import ClaudeForFoundationModels
```

The package, which lets you use Claude as a server-side model through Apple's Foundation Models framework, is in beta. It requires Xcode 27 (beta) and iOS 27, macOS 27, visionOS 27 or watchOS 27 (beta).